The Workflow tool, which splits a task into subtasks for parallel agents, becomes the default route while orchestration mode is on in Anthropic's Python example for the Claude API. The example tells `claude-opus-5-6` to use it on every substantive task and to work alone only on conversational or trivial turns. Size is also specified: the number of subtasks should follow the problem's natural decomposition, and the tool's maximum is not the target.